A computer science student, Lena, is starting a hobby project: a C# flashcard app that uses Claude to write quiz questions. Looking through Anthropic's C# repository, she sees several packages with similar names and wants to know which is the main one rather than an add-on for some platform.

The package she is looking for is called simply `Anthropic`. In the Anthropic C# SDK workspace, anthropics/anthropic-sdk-csharp, that package is the core Anthropic SDK. Its name carries no suffix, and this sets it apart from the six others. Five of those are providers for a named platform: `Anthropic.Bedrock`, `Anthropic.Foundry`, `Anthropic.Vertex`, `Anthropic.Aws` and `Anthropic.GoogleCloud`. The sixth, `Anthropic.Mcp`, holds MCP helpers.

To learn what a given version of the core SDK brought, Lena reads the changelog that the `Anthropic` package maintains itself, where its release notes and version history are kept.